**Q: I'm new to admin work on claude.ai. Where is the switch that lets people sign in to our organization from the Claude add-in in Excel or Outlook?**

Sign-in from the Claude for Microsoft 365 add-in is off by default. As an Owner or Primary Owner, you enable it like this:

1. On claude.ai, switch to the organization.
2. Open Organization settings, then Products, then Office Agents.
3. Turn on "Allow sign-in from the Claude add-in".
4. If your provider is Bedrock, also enter "IAM role for the Microsoft 365 add-in".
5. Select "Save changes".

Be aware that a member who selects "Log in" can also sign in with another paid Claude account or organization, whether this switch is on or off.